**Which locations Claude Code scans first in a plugin**

Custom paths in a plugin's manifest are the second place Claude Code looks for components. It reads the `commands`, `agents`, `hooks` and `mcpServers` locations from `plugin.json` after it has scanned five defaults, which are the directories `./commands/`, `./agents/` and `./skills/` and the files `./hooks/hooks.json` and `./.mcp.json`. The plugin-dev manifest reference describes this defaults-then-custom sequence under the name "Resolution Order".